A sandbox that does not start can cause the request itself to fail in the beta Bedrock API of the Claude Platform, when the session has neither an S3 resource nor an S3 skills folder. In that kind of session the request can wait for the sandbox. This applies to Send Events (`POST /anthropic/v1/sessions/{session_id}/events`) and to a Create Session request (`POST /anthropic/v1/sessions`) that includes `initial_events`.